**Who grants access to the remembered notes?**

A bicycle repair chain gives its parts-ordering agent two memory stores: shop notes that it may update, and a compatibility chart attached with `access: "read_only"`. The agent runs on Claude Managed Agents (beta), self-hosted with the Go SDK's `EnvironmentWorker`, the helper that handles polling, setup and tool runs. Local copies of the stores appear under `/mnt/memory/<store>/`, outside the working directory, and the developer wonders whether to register each path.

No registration is needed. `EnvironmentWorker` adds the session's memory store directories to `AllowedRoots` (Python: `allowed_roots`; TypeScript: `allowedRoots`), so the file tools can reach both. The chart's directory also goes into `ReadOnlyRoots` (Python: `read_only_roots`; TypeScript: `readOnlyRoots`), so `write` and `edit` refuse paths under it.

This policy binds the file tools only. It is not a sandbox and does not constrain `bash`.